# How to make sure a fold is really measured

A fold, in Anthropic's single-agent-loop-kit, replaces a subagent with a skill and tools in the main agent. The kit scores the system on the same eval before and after, and these checks keep that score meaningful.

**1. List the chains first.** Before changing anything, run the coverage script for the subagent being folded and for every subagent that shares a tool with it:

```bash
python3 <skill folder>/scripts/chain_coverage.py <traces file> .claude/hillclimb/<flow> baseline --exclude <router> --agent <name>
```

Each chain in the output needs a baseline task that runs the whole chain and grades its end.

**2. Read the "Break map" in `PLAN.md`.** Look for the rows this kind of change can cause. If the change touches a chain or a break that has no task, stop and say so. A missing chain task must be added before the change; a gap in the break map is for the person to decide. The kit's reasoning is that a change measured on an eval that cannot see its chains has not been measured.

**3. Test moved rules outside the eval.** When a rule leaves the prompt and goes into a tool, call that tool yourself with a case that breaks the rule, confirm it refuses, and keep the call as a unit test. An eval task can pass because the model never attempted the forbidden action, which reveals nothing about the tool.

**4. Score the system you would keep.** Remove the subagent's route and the router rules about it, which should make the system prompt shorter; anything you want to add there probably belongs in the skill. Leave the subagent's code and prompt in the repo, unused, until the person says keep. With the route already gone, the variant being scored is the one that would stay.